**Handoff checklist: dividing the setup of Claude Code GitHub Actions on Google Cloud's Agent Platform**

Running the Claude Code GitHub Action through a cloud provider means creating four things beyond the prerequisites: a GitHub identity, the cloud-side trust configuration, the repository secrets, and the workflow file. This checklist splits them between two people on a team that uses Google Cloud's Agent Platform and a custom GitHub App.

**Access to confirm first**
- Admin access to the repository where the action runs, for installing a GitHub App and adding secrets.
- Permission to create Workload Identity Federation resources and service accounts on Google Cloud. The equivalents elsewhere are IAM roles and OpenID Connect (OIDC) identity providers on AWS, and Microsoft Entra applications on Azure.

**Repository admin: GitHub identity**
- Register the custom app, generate a private key, and keep the downloaded `.pem` file.
- Copy the App ID from the app's settings page.
- Install the app on the repository.

**Cloud admin: trust configuration**
- Use a Google Cloud project dedicated to Claude Code.
- Enable the IAM, Resource Manager, Service Account Credentials, Security Token Service, and Agent Platform APIs.
- Request model access in that project.
- Create the Workload Identity Pool and the service account, then pass along the provider's full resource name and the service account's email address.

**Repository admin: secrets and workflow**
- Add `GCP_WORKLOAD_IDENTITY_PROVIDER` and `GCP_SERVICE_ACCOUNT`.
- Add the two app secrets beside them, `APP_ID` and `APP_PRIVATE_KEY`.
- Create the workflow file, such as `.github/workflows/claude.yml`.